**Is there any way to learn why a request was refused? And why is `stop_details` usually null?**

Read `stop_details` on the refused response. When the Claude Messages API returns `stop_reason: "refusal"`, that object identifies the policy category that triggered the refusal. For every other stop reason, such as `end_turn` or `max_tokens`, the field is `null`, which explains what you normally see. One exception applies: on a request that enables Resumable Messages, a beta feature that lets a turn span several requests, every response has `stop_details`, and its `type` repeats the value of `stop_reason`. With that beta on, a non-null `stop_details` doesn't indicate a refusal, so check `stop_reason` itself.